Dropdown options in a construction company's access-request form are typed in by hand, and they go stale whenever an administrator adds or renames a role in Claude Enterprise.

The Compliance API's List Compliance Roles endpoint can fill the dropdown. It returns a paginated list of the role records defined on one organization:

```bash
curl --fail-with-body -sS \
  "https://api.anthropic.com/v1/compliance/organizations/91012d09-e48b-438e-a489-1bebfd8fa6f9/roles" \
  -H "x-api-key: $ANTHROPIC_COMPLIANCE_ACCESS_KEY" \
  -H "anthropic-version: 2026-10-21"
```

Records carry fields such as `id` (prefixed `rbac_role_`), `name`, `description`, `created_at` and `updated_at`. The form can display `name`, use `description` as help text and store `id`. When it later needs a single role, Get Compliance Role returns one by ID.

Both endpoints require a Compliance Access Key with the `read:compliance_org_data` scope. The list takes the same `limit` and `page` parameters as the organization users endpoint: while `has_more` is `true`, send `next_page` back unchanged as `page`.